**Which environment variables does a Zoom Contact Center integration normally use, and is there a list in the Zoom plugin for Claude?**

Yes, there is one. The Zoom plugin lives at `partner-built/zoom-plugin` in Anthropic's knowledge-work-plugins GitHub repository, and its contact-center skill has a reference file of standard `.env` keys for Zoom Contact Center. It names nine: `ZOOM_CLIENT_ID`, `ZOOM_CLIENT_SECRET`, `ZOOM_REDIRECT_URI`, `ZCC_CHAT_ENTRY_ID`, `ZCC_VIDEO_ENTRY_ID`, `ZCC_ZVA_ENTRY_ID`, `ZCC_CAMPAIGN_API_KEY`, `ZCC_WEB_API_KEY` and `ZCC_SCHEDULED_CALLBACK_API_KEY`. The first three cover OAuth, the next three route to entry points, and the last three are campaign, embed and callback keys. For each one, the file says when it is needed, what it is used for and where to find the value.